Two administrators at a software company disagree about whether the overview of recent changes in their Claude organization settings covers a week or a month. One of them, Mei, settles it with the Claude Compliance API instead of comparing screenshots.

She calls `GET /v1/compliance/organizations/{organization_id}/settings` and reads two entries. The boolean `security_posture_page_enabled` reports whether the Security Center page in organization settings is on. The integer `security_posture_comparison_window_days` gives how many days of changes Security Center is set to show, either 7 or 30.

```json
{"type": "integer", "name": "security_posture_comparison_window_days", "value": 30}
```

An entry like this one means a 30-day window. As with any integer setting from this endpoint, null means that no limit or value is in force.